The `policy-monitor` skill in Anthropic's privacy-legal plugin, published in the claude-for-legal repository, finds places where a privacy policy has fallen behind what a team actually does. It does not update the policy itself. For each gap it drafts suggested language and flags the decisions that need to be made, and the work of changing the policy stays with people: a human reviews and approves every change.